When should a homework helper re-enable its "next question" button? The developer stops reading at the first pause, which cuts off answers that were only waiting on a tool.

A Claude Managed Agents session with async tools signals a pause with `session.status_idle`. If `stop_reason.type` is `"requires_action"`, the client keeps reading. Any other stop reason ends the turn, and so does `session.status_terminated`. An idle event may also carry `stop_details`, which marks an early stop such as a refusal; `stop_details.type` says which kind. This Python function returns `True` when the turn is over:

```python
def turn_is_over(event) -> bool:
    if event.type == "session.status_idle":
        if event.stop_details:
            print(f"Stopped early: {event.stop_details.type}")
        return event.stop_reason.type != "requires_action"
    return event.type == "session.status_terminated"
```

The helper enables the button on `True`, and it can use the early-stop type to explain an incomplete answer to the student.